Before writing any application code, Rafael wants to try adding one project label from his terminal to confirm that his credentials work. His bank is an eligible Claude Enterprise organization with the project tags beta.

A curl call to the Add Project Tag Value endpoint of the Claude Admin API does this:

```bash
curl https://api.anthropic.com/v1/organizations/apps/project_tag_keys/$PROJECT_TAG_KEY_ID/values \
    -H 'Content-Type: application/json' \
    -H 'anthropic-version: 2026-10-21' \
    -H 'anthropic-beta: ce-project-tags-2026-10-09' \
    -H "Authorization: Bearer $ANTHROPIC_API_KEY" \
    -d '{"value": "x"}'
```

Rafael sets `PROJECT_TAG_KEY_ID` to the tag key's ID, prefixed `tkey_`, and `ANTHROPIC_API_KEY` to an organization-level Admin API key with the `write:project_tags` scope. He replaces `x` with the text he wants on the key's list. Of the two Anthropic headers, `anthropic-version` is optional and `anthropic-beta` is required; dropping the beta header returns `404`.